For a quick trial of Claude Desktop on 3P with one team, the easiest route to Google Cloud's Agent Platform (formerly Vertex AI) is a shared service account whose key file is placed on each device. That convenience has two costs: a long-lived secret ends up distributed to every machine, and Cloud Audit Logs identify the service account rather than individual users. Broad rollout on this approach is not recommended. Administrators who choose it set the `inferenceVertexCredentialsFile` key.